A developer maintaining a weather-alert script on Compute Engine has obtained a Google-signed identity token and is unsure whether that is the credential to put on Claude API calls.

It is only the first of three steps in Workload Identity Federation (WIF), the Claude Platform feature for authenticating with a workload's cloud identity. With the Google issuer and a federation rule already registered at Anthropic, the script does the following:

1. It fetches the identity token for its attached service account from the Google Cloud metadata server.
2. It exchanges that token at `POST /v1/oauth/token`.
3. It calls the Claude API with the access token that comes back.

Success is easy to recognize: the response holds an `access_token` beginning with `sk-ant-oat01-` and an `expires_in` value counted in seconds. If the script runs longer than `expires_in`, it must refresh on a timer and exchange again.